"Does this tool just have a list of state deadlines baked in?" asks a general counsel at a trucking company, worried about acting on a stale rule.

It does not. The termination-review skill, part of the employment-legal plugin in Anthropic's anthropics/claude-for-legal repository, says that it does not state the law. Jurisdiction-specific rules and release consideration periods are researched and cited at the time of each review, not stored.

What the skill does supply is a checklist. Its stated purpose reads: "Most terminations are fine. A few are lawsuits waiting to happen." The checklist is there to catch the second kind before the decision is final. For her drivers in different states, each review brings its own research and citations, which a lawyer then verifies.